**Our team reaches Claude through Microsoft Foundry. What has to change in the request that lists a skill's versions?**

Compared with the direct Claude API example, three things differ: the host, a path prefix and the authentication header. On Microsoft Foundry, the beta List Skill Versions call is:

```bash
curl https://$ANTHROPIC_FOUNDRY_RESOURCE.services.ai.azure.com/anthropic/v1/skills/$SKILL_ID/versions \
    -H 'anthropic-version: 2026-10-21' \
    -H "api-key: $ANTHROPIC_FOUNDRY_API_KEY"
```

The host is built from your Foundry resource name followed by `.services.ai.azure.com`. The path begins with `/anthropic`, placed ahead of `/v1/skills/$SKILL_ID/versions`. The Foundry key travels in an `api-key` header, where the direct API example uses `Authorization: Bearer`. The `anthropic-version` value, `2026-10-21`, is the same in both examples.